Claude Code ships without the pre-built document Skills for PowerPoint, Excel, Word and PDF, yet it does bundle an open-source Agent Skill aimed at API development. That Skill spans eight programming languages and gives Claude current API reference material, SDK documentation and best practices. Its name is the Claude API skill. Besides arriving with Claude Code, it is available for installation from the skills repository that Anthropic publishes at https://github.com/anthropics/skills.